# Code review: summarizing Compliance API activities in Python

The function below turns activities from the `data` array of GET `/v1/compliance/activities` into one-line summaries.

```python
def summarize(a):
    if a.get("type") == "ccr_role_channel_assignment_updated":
        return f"{a['role_id']}: {len(a['agent_ids'])} channels"
    if a.get("type") == "ccr_routine_tags_updated":
        return f"{a['session_id']}: {a['set_claude_project_tag_key_ids']}"
```

**Comment 1: the channel total is wrong for large roles.** `ccr_role_channel_assignment_updated` is emitted when an org owner or admin sets or replaces the Slack channels that an RBAC role's holders may configure for Claude in Slack. Its `agent_ids` array, listing the channel-silo agents (`cagt_...`) assigned after the write, is optional and holds at most 100 entries. Use `channel_count` for the uncapped total, and show `previous_channel_count` for the number before the write.

**Comment 2: a routine has a different ID field.** `ccr_routine_tags_updated` concerns a Claude Code routine, also called a scheduled task in the apps. It is identified by `scheduled_task_id`, such as "trig_01HX...".

**Comment 3: removals are dropped.** Tag changes arrive in two optional arrays. `set_claude_project_tag_key_ids` lists keys whose value was set or changed, and `removed_claude_project_tag_key_ids` lists keys whose value was removed. Both hold tagged IDs of tag keys. The session counterpart, `ccr_session_tags_updated`, uses the same pair of arrays.

The revision reads:

```python
def summarize(a):
    if a.get("type") == "ccr_role_channel_assignment_updated":
        return (f"{a['role_id']}: {a['previous_channel_count']} -> "
                f"{a['channel_count']} channels")
    if a.get("type") == "ccr_routine_tags_updated":
        changed = a.get("set_claude_project_tag_key_ids", [])
        removed = a.get("removed_claude_project_tag_key_ids", [])
        return f"{a['scheduled_task_id']}: set {changed}, removed {removed}"
```